**Decision guide: fixing a noisy agent, based on Warp's experience**

A first-pass prompt that gets 80% of a task right can still annoy its users. Warp, the AI-powered terminal and agentic development environment, saw this when its engineers complained of unhelpful comments and low-quality output from an internal code review agent. The choices below draw on the account published on claude.com on August 26, 2026.

**Considering manual prompt rewrites?** Warp tried rewriting its prompt based on observed code review failures. The output became more usable, but the approach didn't scale.

**Considering better context files?** Improving files like AGENTS.md helped Warp, though it remained far from a complete fix.

**Want changes that people can inspect?** Warp keeps agent knowledge in skills, which are plain files held outside the raw prompt, and the article says agents are extremely good at updating them. An edit can pass through an ordinary pull request and code review, where it is reviewable, approvable and mergeable. Once it is merged, the next run of the inner skill (the one holding the domain instructions) inherits it.

**Choosing between a rule list and principles?** The Warp team prefers principles accompanied by the why, so that the agent reasons and generalizes. Founder Zach Lloyd suggests writing "as though you're instructing a smart person, not like you're programming a computer," and he rates "Look for repeated code" above exhaustive variable naming rules.

**Deciding what feedback to seek?** Favor quality. The team finds that a little detailed, domain-specific feedback from a senior engineer can outweigh many cursory reactions, because a thumbs up or down doesn't say why. Volume still helps, and Lloyd says a bigger corpus of quality signal is better.